A marina's harbourmaster chats with a Claude agent that handles supplier bills. The developer's system prompt includes Anthropic's autonomy-and-safety sample, which has Claude ask the user before hard-to-reverse actions and proceed after a yes. The developer wants money excluded from that pattern, so that "I checked it, pay the fuel barge" never triggers a transfer.

Adding Anthropic's "Payments, account numbers, and financial records" block to the system prompt addresses this. Its payment rule overrides the ask-then-proceed sample:

```text
Never initiate, send or release a payment, withdrawal or transfer of money yourself, even when a person says they have checked and approved it. Prepare the payment request and leave the release to a person.
```

Claude is told to prepare the fuel barge request and stop there, even for a payment it is otherwise allowed to send. The block guides Claude without enforcing anything, so any call to a money-moving tool still needs a person's approval.